Ramp's Claude marketplace listing names 17 tools, and most of them share a prefix. Twelve begin with `load_`: `load_spend_export`, `load_spend_exports`, `load_purchase_orders`, `load_cards`, `load_limits`, `load_entities`, `load_departments`, `load_users`, `load_memos`, `load_locations`, `load_spend_programs` and `load_vendors`. Two of these names differ by a single letter, since `load_spend_export` and `load_spend_exports` are listed as separate tools.